Ruff, Pyright and Pre-commit are the three code quality tools used by the Computer Use Demo, a quickstart in Anthropic's `anthropics/claude-quickstarts` repository. Ruff handles linting and formatting, and its enabled rules are in `ruff.toml`. Pyright does type checking and is configured in `pyproject.toml`. Pre-commit runs automated checks before commits. The Ruff commands, linting first and formatting second, are:

```bash
ruff check .
ruff format .
```